Every night a librarian's script asks Claude to write short descriptions for newly catalogued books. Nobody is waiting on the answers, yet the script sends ordinary requests and pays the standard price for each.

The Batch API on the Claude API fits this job. It is a cost lever that defers non-interactive workloads to an asynchronous queue, and it appears as step 6 in the Claude Cookbook guide "Cost Optimization on the Claude API". The guide's Python notebook, using a price snapshot from August 9, 2026, computes batch cost at 0.5 times the standard cost. Its `usage_cost()` helper takes a `batch` argument and ends like this:

```python
return cost * (0.5 if batch else 1.0)
```

By that calculation, a run that costs $4 at standard rates comes to $2 in a batch. The snapshot's rates are hardcoded and subject to change.